**I was about to write my test cases as JSON for the Claude Cookbook tool evaluation notebook. Will that load?**

No, the Python "Tool evaluation" notebook (September 10, 2025) reads XML. Its function `parse_evaluation_file` uses `xml.etree.ElementTree`, collects every `<task>` element with `root.findall(".//task")`, and looks for two children in each: `<prompt>` and `<response>`, the latter being the expected answer. One task looks like this:

```xml
<task>
  <prompt>...</prompt>
  <response>...</response>
</task>
```

A task missing either child is skipped, and surrounding whitespace is stripped from both values. The parser is meant for a trusted local file. If parsing fails, the function prints the error and returns an empty list instead of raising.